**Self-hosted runners and symbolic links**

Self-hosted runners for Claude Code check the paths of the sessions they are given. Claude Code 2.1.325 (November 13, 2026) changed them to refuse a session when its session folder or its repository path is a symbolic link. One exception applies: a checkout produced by a `checkout` hook is not refused on these grounds.